An IT manager at a logistics firm, Grace, has been asked whether installing an AI agent in the company chat tool is enough to make staff and agents work well together, or whether the rollout plan needs more.

Anthropic's answer, in its June 24, 2026 article "Building effective human-agent teams," is that it needs more. The company said it had been testing the technology required to make human-agent teams successful for the last several months. Specific agent capabilities form the technical foundation an agent needs to participate productively across a team of many humans. Anthropic concluded that success requires more than that foundation: "teams need specific ways of working and shared norms, too." The article's lessons cover such practices, including working in public with broad context and giving every human and agent a defined role with the right tools.